Getting SDK events dispatched in a Zoom Video SDK for Linux program takes more than keeping the process alive: a loop made of while and sleep will not deliver them. The Zoom plugin's video-sdk/linux skill, published as a partner-built plugin in the `anthropics/knowledge-work-plugins` repository, states that the SDK requires a GLib main loop instead, and that the application has to call `g_main_loop_run()`.